Two settings need attention before anyone copies the demo agent for real work: the permission on `bash` and the session budget. In the demo, `bash` keeps the toolset default of `always_allow` and no budget is set, because the sandbox is the control being shown. The advice to configure both for your own agents, following the security guide, comes from the README of the openshell-policy quickstart in anthropics/claude-quickstarts.